**Briefing for Agency Team Leads: What the Productive Connector for Claude Offers Each Role**

The Productive connector brings a Productive workspace into a chat with Claude. This briefing sorts several abilities from its marketplace listing by the people likely to use them.

**Sales staff.** In the sales CRM area, the connector can both access and update records. Four kinds are named: the deals pipeline, companies, contacts and proposals.

**People who plan staffing.** The resourcing area lets Claude view team bookings, time off and service allocations. A related area, people and organization, lets it look up people, teams, roles and reporting structure. The listing's verbs for these two areas are "view" and "look up."

**Anyone who records hours.** Time entries can be logged, updated and deleted through the connector. Timers can be started and stopped, and timesheet submissions can be managed.

**Whoever evaluates the connector first.** A separate Sandbox server exists for testing without touching live data. It is relevant to the sales and time tracking areas in particular, since those include actions that change or remove records, such as updating a deal or deleting a time entry. A team lead can try such requests against the Sandbox server and leave the agency's real pipeline and timesheets as they are.